**I'm new to the Claude API beta. Am I right that making a memory store and seeing the ones that exist use the same URL?**

Yes. In the Claude API beta reference, both operations use the path `/anthropic/v1/memory_stores`, and the HTTP method decides which one runs:

```
POST /anthropic/v1/memory_stores
GET /anthropic/v1/memory_stores
```

The POST request is Create a Memory Store, and the GET request is List Memory Stores. Neither path contains an identifier. A `memory_store_id` appears only in the paths that address one particular store or the things nested under it, such as `/anthropic/v1/memory_stores/{memory_store_id}`.